Having accepted only the zero data retention (ZDR) terms sends a company to the User profiles guide, because the customer setup for Enterprise Frontier Safeguards (EFS) is not its route without the EFS terms. Wanting the safeguards for your own team's Claude work leads somewhere else again, to getting EFS for your internal organization. The route for companies that serve Claude to their own customers and want those customers covered is the beta offering of EFS to customers.